Old notes from a self-managed Kubernetes cluster tell an operations engineer to install an identity webhook by hand before a weather-alert rewriter can log in to the Claude API without keys. The new home is Azure Kubernetes Service (AKS), where that step is unnecessary. For Workload Identity Federation (WIF) through Entra Workload Identity, turning on workload identity installs the `azure-workload-identity` mutating webhook automatically; manual deployment is only for non-AKS clusters. One command enables the OpenID Connect (OIDC) issuer and workload identity, and a second captures the issuer URL that the federated credential on the managed identity needs later:

```bash
az aks update \
  --resource-group <RESOURCE_GROUP> \
  --name <CLUSTER_NAME> \
  --enable-oidc-issuer \
  --enable-workload-identity

AKS_OIDC_ISSUER=$(az aks show \
  --resource-group <RESOURCE_GROUP> \
  --name <CLUSTER_NAME> \
  --query oidcIssuerProfile.issuerUrl -o tsv)
```